**Layers of error in a DCF audit**

A discounted cash flow (DCF) model can fail at several levels, and the audit-xls skill in Anthropic's anthropics/financial-services repository (earnings-reviewer plugin) gives Claude checks for each during a whole-workbook audit.

The lowest level is the cell. At every scope, the skill looks for `#REF!`, `#VALUE!`, `#N/A`, `#DIV/0!` and `#NAME?` errors, for a `SUM` or `AVERAGE` range that drops its first or last row, and for a formula that departs from the pattern of its row or column neighbors. Constants buried in formulas count too: the skill's example is `=A1*1.05`, where `1.05` ought to be a cell reference.

Above that sit the income statement tests. The revenue build should tie to segment or product detail. Tax expense should equal pre-tax income × tax rate, allowing for deferred tax adjustments. Share count should tie to the dilution schedule of options, converts and buybacks.

A model can be arithmetically correct and still implausible, so logic and reasonableness checks follow. They flag revenue growth above 100% without explanation, margins outside industry norms, hockey-stick projections that ramp unrealistically in out-years, and EBITDA that compounds to absurd dollar amounts by Year 10. They test edge cases, flagging a model that breaks at 0% or negative growth or at negative EBITDA, or whose leverage goes negative. Terminal value above about 75% of DCF enterprise value is a yellow flag.

Five bugs are specific to DCF mechanics. The discount rate may be applied to the wrong period, mid-year versus end-of-year. Terminal value may never be discounted back. The weighted average cost of capital (WACC) may use book values instead of market values. Free cash flow may include interest expense though it should be unlevered, and the tax shield may be counted twice.